Strategic work replaced repetitive tasks for human support teams once AI took on routine inquiries, a Claude customer case study reported. At Fundrise, a real estate investment platform, the Investor Relations team could focus on complex investment strategy questions rather than routine password resets or account statement queries. The company said to have already seen AI raise the role of support teams in this way was Intercom, maker of Fin, the Claude-powered customer service AI agent that Fundrise had implemented.